# Review comments on a draft Claude API latency report

An engineer drafted a summary of work to cut response time in an application built on the Claude API. The draft read:

> We found one configuration that is much faster, at a higher cost per task. We also suggest trimming the system prompt, which is a safe change. Appendix: every setting we looked at, including the ones with no bearing on this app.

**Comment 1: the paid result stands alone.** The faster, dearer configuration is the only result shown. Without the no-extra-cost result next to it, nobody can tell how much of the gain came from the other changes. Add the best configuration at no more than today's cost in an adjacent column. The gap between the two columns is what the extra dollars buy.

**Comment 2: "safe" is unsupported.** The prompt trim has not been checked for quality. The most that can be said of an unverified change is that it is "least likely to change the answers", and only where that is a fair description. Name the confirming check in the same sentence: here, running the trimmed prompt against the project's eval, the task set that scores output quality.

**Comment 3: the appendix is padding.** A list of settings that do not matter buries the ones that do. Cut it to the handful of items that bear on the decision the reader has to make.

**Comment 4: the gaps are hidden.** The draft never says which relevant options went untried. Omitting them is as much a failure as padding the list. State plainly what is untested, so the reader does not take silence as evidence that an option was ruled out.